**I've got half-finished edits in my working tree and a Claude Code watch running on the same branch. Claude leaves uncommitted files alone, doesn't it?**

It may not. During a watch, the work on your pull request that follows `/ship`'s review or `/steward`, Claude shares your checkout. It can edit a file that you're in the middle of changing, and it can commit that file with your uncommitted work in it.

There is a limit on some git commands. When Claude acts without a message from you, Claude Code refuses `git stash`, `git reset`, `git checkout`, `git add -A`, and `git commit -a` from Claude. For your next change, work in another folder, such as a second clone.